`total_input_tokens * 100 / context_window_size` is the calculation a Claude Code status line script uses to track usage against the model's full context window. Both fields belong to the `context_window` object in the stdin JSON. The built-in `context_window.used_percentage` isn't a substitute: in a local session it's relative to the auto-compact window unless auto-compact is off (before v2.1.336, it was relative to `context_window_size`).

```bash
input=$(cat)
echo "$input" | jq -r '.context_window.total_input_tokens * 100 / .context_window.context_window_size'
```